**The planner and reviewer agents in the road trip planner quickstart**

The planner agent in the road trip planner quickstart (anthropics/claude-quickstarts, built on Claude Managed Agents) calls two vendor APIs, those of the National Park Service and Windy, using keys that it never holds. Once it has a draft, the planner hands that draft to a second agent for a quick critique. The second agent is an Opus reviewer, and it runs as a session thread.